**Who sees prompts and request credentials when Claude Code uses a custom address**

The operator of a custom cloud provider address gets developers' Claude Code prompts along with the material that signs each request. That material may be an AWS signature and session token, a Google Cloud or Azure token, or a token from the **Helper script** or identity provider, and its origin may be a developer's own cloud sign-in. Before version 2.1.336, Claude Code relies on the computer's own provider setting and won't start without one. From that version, the address comes from **Bedrock base URL**, or the equivalent field for another cloud provider, in the Enterprise Admin Console.